**Q: I've got the Zoom Meeting SDK tarball for Linux. Where do all these headers and .so files go?**

The quick start in the Zoom plugin's `meeting-sdk/linux` skill has you download `zoom-meeting-sdk-linux_x86_64-{version}.tar` from marketplace.zoom.us, extract it with `tar xzf`, and sort the contents into a `demo` project. Headers from `h/` go to `demo/include/h/`. The `lib*.so` libraries and the `qt_libs` folder go to `demo/lib/zoom_meeting_sdk/`, and `translation.json` goes to that directory's `json/` folder.

```bash
tar xzf zoom-meeting-sdk-linux_x86_64-{version}.tar

mkdir -p demo/include/h demo/lib/zoom_meeting_sdk
cp -r h/* demo/include/h/
cp lib*.so demo/lib/zoom_meeting_sdk/
cp -r qt_libs demo/lib/zoom_meeting_sdk/
cp translation.json demo/lib/zoom_meeting_sdk/json/

cd demo/lib/zoom_meeting_sdk && ln -s libmeetingsdk.so libmeetingsdk.so.1
```

The last line creates the symlink `libmeetingsdk.so.1` pointing to `libmeetingsdk.so`, and the skill labels that symlink as required.